**No MCP extension turns on by itself**

Using a Model Context Protocol (MCP) extension always takes a deliberate choice by the implementer. Maturity makes no difference: a Stable extension such as those in `ext-auth` starts switched off, just as a Beta or Experimental one does. The opt-in matters because extensions at the two earlier stages change without review by Core Maintainers. This disabled-by-default rule is one of the security controls named in SEP-3392, the Extension Lifecycle proposal created on 2026-09-25.